Naming matters when a customer creates an IAM role to work with an Enterprise Frontier Safeguards (EFS) bucket. A role called `anthropic-efs-deployer`, for example, would be refused, because it carries the reserved prefix without the stack's 20-character `RoleDigest`. Among roles with that prefix, only pathless ones in the same AWS account that start with `anthropic-efs-<RoleDigest value>-` get through. Customer roles, such as the one deploying the CloudFormation template, should omit `anthropic-efs-` from both name and path. The refusal comes from the S3 bucket policy.